A compaction threshold of 200,000 tokens can be typed in Claude Code as `200000`, as `200k`, or simply as `200`. The shortest form works because bare numbers from 100 to 1000 count as thousands. Suffixes `k` and `M` are also understood, as in `500k` or `1M`. These forms are accepted by both the `/autocompact` command and the `--autocompact` flag, and the smallest window either one takes is 100K tokens.